Volunteers at a food bank want a screen that shows donations and pickups. The one developer among them sends a current Claude model a four-word request through the Claude API, "Create an analytics dashboard", and wonders how to get something fuller without writing a long specification.

Modifiers are the suitable technique. These are words added to an instruction that ask for more quality and detail, and they can improve the output of current Claude models. The bare request becomes:

```text
Create an analytics dashboard. Include as many relevant features and interactions as possible. Go beyond the basics to create a fully-featured implementation.
```

The first sentence is unchanged. The two added sentences tell Claude how ambitious the result should be. Framing instructions with modifiers is one of the recommended steps when moving prompts from earlier Claude generations to current models.